Three drawings go from Claude to an architecture firm's project tool, and none of them arrives. Lena, who wrote the firm's connector, finds that only one of the three addresses her server returned had a `Cookie` header attached. She wonders why the other two failed.

This is how Claude's file transfers (the experimental MCP extension `io.modelcontextprotocol/files`) treat a bad target, the object that says where Claude sends or gets one file. When an upload target's host, query, header, or field breaks a rule, Claude refuses the server's whole response, including the targets for other files. `Cookie` is one of the headers that Claude refuses, so it sank all three. Downloads behave differently: Claude leaves the offending target's file out of the result, or replaces the result with an error. Lena should check every upload target against the rules before her server responds.